A freelance developer has a custom video call page built on Zoom that won't connect, and she is about to spend the afternoon stepping through code. She wants a quick way to rule out the usual mistakes first.

The Video SDK 5-Minute Preflight Runbook exists for that moment. It is the file `skills/video-sdk/RUNBOOK.md` in the partner-built Zoom plugin, part of Anthropic's `knowledge-work-plugins` GitHub repository. It is meant to be used before deep debugging, and it says it catches the most common Zoom Video SDK failures fast. Its checks cover product choice, lifecycle order, token generation, rendering pattern and delivery method.

The runbook describes its own status as a recommended operational convention. It is not a required skill file, because the standard entrypoint for an agent skill is `SKILL.md`.